**Automatic or explicit caching for a Claude prompt made of a fixed rulebook plus a different ticket every call?**

Explicit. Automatic caching, the single top-level `cache_control` field, puts its breakpoint on the last cacheable block. Here that block is the ticket, so the prefix hash differs on every request. Mark the last unchanging block yourself, and every subsequent request reads the cached prefix. In the Python SDK:

```python
response = client.messages.create(
    model="claude-opus-5-6",
    max_tokens=1024,
    system=[
        {
            "type": "text",
            "text": rulebook,
            "cache_control": {"type": "ephemeral"},
        }
    ],
    messages=[{"role": "user", "content": ticket}],
)
```

Automatic caching is best for multi-turn conversations with a growing history. It is unavailable on Amazon Bedrock (`bedrock-runtime`), where a top-level `cache_control` returns a 400 error.